**Q: A coworker told me that old thinking from previous turns is handled identically by all Claude models. True?**

No. Which earlier thinking blocks stay in context varies with the Claude model you call. A thinking block is the part of a Claude API response that holds thinking, and a conversation with several turns can have earlier ones behind it. What one model retains from those earlier blocks tells you nothing certain about what another model retains. If you move a multi-turn application to a different Claude model, recheck this behavior for the new one. The Thinking context and caching reference page on Claude Platform states which earlier thinking blocks each model keeps.